`voyage-4` provides balanced performance for general-purpose text embedding with Voyage AI. Two sibling models are recommended alongside it, each leaning one way:

| Model | Recommended for |
| --- | --- |
| `voyage-4` | Balanced performance |
| `voyage-4-large` | Best quality |
| `voyage-4-lite` | Lowest latency and cost |

All three turn text into embeddings, numerical vectors that let an application measure semantic similarity for tasks such as search and recommendations.